**Q: Beginner here. How does Claude learn what arguments my function takes, and which of them are mandatory?**

Both come from the `input_schema` in your custom tool's definition. Its top level has `"type": "object"`. The `properties` map lists the arguments, giving each a `type` and a `description`. The `required` list names the mandatory ones.

For a `get_weather` tool in the Claude Messages API, written in Python, the schema looks like this:

```python
"input_schema": {
    "type": "object",
    "properties": {
        "location": {
            "type": "string",
            "description": "City and state, e.g. San Francisco, CA",
        }
    },
    "required": ["location"],
}
```

Here `location` is the only argument. It is a string, its description includes a sample of the format, and it appears in `required`. The schema sits beside the tool's `name` and `description`.